**A harmless-looking command now waits, or gets blocked**

Fatima, a site reliability engineer, leaves Claude Code in auto mode, where a classifier reviews actions before they run. After an update she notices that shell commands that only read data pause for a moment, and one of them is refused. She suspects that her sandbox setup broke.

A deliberate change can explain what she sees. Claude Code 2.1.281, released September 23, 2026, changed auto mode so that read-only and sandboxed shell commands also wait for the classifier's review and are blocked when it flags them. The change holds only where that review runs server-side. In such a session, being read-only or running inside the sandbox does not exempt a shell command from review. For Fatima, the short wait is the review itself, and a block of this kind means that the classifier flagged the command.